# Field guide: three levels of EFS model coverage

Five platforms let an approved company offer Enterprise Frontier Safeguards (EFS) to its eligible customers, who then use supported Claude models with safety data stored in a bucket that the company or the customer holds. Two things are constant across all five: the status is beta, and the Messages API is the only API listed. Model coverage is what varies, and it comes in three levels.

**A named list of 16.** The Claude API and Claude Models on Google Cloud (Anthropic managed) share this level. Their common list holds three Fable, seven Opus, four Sonnet and two Haiku models, so a model supported on one of these platforms is supported on the other.

**Three Fable models.** Claude Models on Google Cloud (Google managed) and Amazon Bedrock (bedrock-runtime) list Claude Fable 5.2, Claude Fable 5.1 and Claude Fable 5, with nothing from the other families.

**All models.** Claude Platform on AWS uses this phrase in place of model names.

Each cloud spans two levels, which settles where a given model has to run. On Google Cloud, the label in parentheses is the deciding detail. A product that pairs Claude Fable 5.2 with Claude Haiku 4.5, for example, needs the Anthropic managed offering for its Haiku traffic, since that is where supported Opus, Sonnet and Haiku models are listed. On AWS, the same pairing points to Claude Platform on AWS for Claude Haiku 4.5, because Amazon Bedrock (bedrock-runtime) stops at the three Fable models.